# Worked example: sizing a campaign's Canva budget

Before building a calendar, the canva-creator skill in Anthropic's small-business plugin estimates how much Canva generation a campaign needs and shows the owner the result. Two figures drive the estimate. The default is 3 candidate designs for each Canva-bound row, meaning each calendar row that gets a social design. Each design costs about 5 API calls, covering autofill, export and polling.

The skill's own example has eight social rows:

```
Generation budget for this campaign:
  Canva (social) rows: 8
  Candidates per row:  3   (default — say "single candidate" to use 1)
  Total designs:       24
  API calls (approx):  ~120  (autofill + export + polling)

Canva limit: 100 requests/minute. This will take ~2-3 minutes of
generation, well within your tier limits. Proceed?
```

Eight rows at 3 candidates give 24 designs, and 24 designs at about 5 calls give roughly 120 calls. Suppose the campaign had 11 social rows instead. The default would project 33 designs, which exceeds the skill's threshold of 30, so Claude would recommend single-candidate mode upfront. The stated reason is that large campaigns run out of headroom fast. The owner may choose 1, 2 or 3 candidates per row before Stage 1 starts, and the chosen value is locked for the entire session.

Stage 1 then lays out the rows themselves. Claude takes content themes, channels, cadence and hard dates (launches, sales, holidays) from the brief and builds a calendar table whose `Path` column sends each row to Canva or to text-only drafting. Every email row is tagged `Text-only`. The calendar stops at 30 days unless the brief specifies otherwise, and conflicts such as two same-day posts for one product are flagged up front.